Prompt caching on Claude Platform, which reuses cached prompt prefixes, lists these supported model IDs. Fable and Mythos: `claude-fable-5-2`, `claude-mythos-5-2`, `claude-fable-5-1`, `claude-mythos-5-1`, `claude-fable-5`, `claude-mythos-5` and `claude-mythos-preview`. Opus: `claude-opus-5-6`, `claude-opus-5-5`, `claude-opus-5`, `claude-opus-4-8`, `claude-opus-4-7`, `claude-opus-4-6` and `claude-opus-4-5-20251101`. Sonnet: `claude-sonnet-5-6`, `claude-sonnet-5-5`, `claude-sonnet-5` and `claude-sonnet-4-6`. Haiku: `claude-haiku-5-5` and `claude-haiku-4-5-20251001`. That makes twenty IDs in total.